**Which key and permission for listing compliance review notices?**

Use an Admin API key that has the `read:compliance_review_cases` scope. A key with that scope can call `GET /v1/compliance/review/notices`, the List Review Notices endpoint in the Claude API's beta Compliance API, which lists the notices Anthropic has sent to the organizations the key can reach.

The scope name mentions cases rather than notices, but it is the right one for this endpoint. Holding the scope lets you make the call, while the contents of the response still depend on case access: a notice appears only if the key can read all of the cases listed in its `case_ids`.